While budgeting for a homework feedback tool built on the Claude API, a developer at an education startup hits a cost question that the published rates don't seem to answer. He has been guessing at a number in his spreadsheet and asking around in developer forums.

Anthropic provides an address for this case: additional questions about Claude API pricing go to support@anthropic.com. He can write up his question and send it there in place of relying on a guess. A few neighboring needs have their own destinations. The most current pricing information is at claude.com/pricing. Buying credits and managing payment methods happen on the Billing page of the Claude Console, `platform.claude.com/spending/billing`. Enterprise pricing discussions, such as volume discounts or custom terms, go to sales@anthropic.com. His remaining pricing question belongs with the support address.